**Q: Listing Zoom Phone SMS campaigns and fetching one campaign are both reads, so one scope covers both, right?**

No. The granular scopes reference in the Zoom plugin for Claude (`skills/oauth/references/granular-scopes.md` in anthropics/knowledge-work-plugins) gives the two endpoints different resource names. "List SMS campaigns" uses `phone:read:list_sms_campaigns:admin` or `phone:read:list_sms_campaigns:master`. "Get an SMS campaign" uses `phone:read:sms_campaign:admin` or `phone:read:sms_campaign:master`.

Both OAuth scopes share the `read` action, but the listing scope carries the `list_` prefix and the plural `campaigns`, while the single-campaign scope names `sms_campaign` in the singular. An app that shows all campaigns and then opens one of them calls two endpoints mapped to two separate scopes.